**True or False: Five Claims About the `ant` CLI**

*1. In `ant`, the action is typed before the resource.*
False. The order is resource, then action: `ant <resource>[:<subresource>] <action> [flags]`, as in `ant models list`. Nested resources are joined with colons. `ant --help` lists every resource, and `--help` after a subcommand lists that subcommand's flags.

*2. `ant beta:agents retrieve --agent-id agent_01...` works without a `--beta` flag.*
True. Beta resources such as agents, sessions, deployments and environments sit under the `beta:` prefix, and their commands attach the appropriate `anthropic-beta` header themselves. Reserve `--beta <header>` for overriding the default, such as opting into a different schema version.

*3. Claude Models on Google Cloud (Anthropic managed) is configured with `--workspace-id` and `--base-url`.*
False. It has four flags used instead of those two: `--google-cloud-project`, `--google-cloud-workspace-id`, `--google-cloud-location` and `--google-cloud-base-url`.

*4. A YAML parser can read a stream's events printed with `--format yaml`.*
True. The events of a stream, like the items of a list, form one YAML list. Adding `--raw-output` changes this for strings picked out by `--transform`, the flag that reshapes a response with a GJSON path: under `--format yaml --raw-output` they print as plain lines.

*5. A `--transform` path that matches nothing always makes the command fail.*
False. When the path runs against each item of a list or a stream, an unmatched item prints in full and the command doesn't fail. Failure with exit code 1 belongs to the other case, where the path runs against a response body.